# Worked example: three messages on the way to a running PR Steward

Dana is an Owner of her company's Claude organization. She wants to set up PR Steward, the Claude Code feature that watches GitHub pull requests, so she opens the **Claude Ship** page at https://claude.ai/admin-settings/claude-ship. That page displays the messages that come up during setup, and she meets three of them.

**First message: PR Steward isn’t available for your organization.** Dana has two things to check. One is the PR Steward requirements, and she confirms that her organization meets them. The other is the **Runs for** setting. It's set to **Listed users only**, and in that case the fix is to add a username. She adds one.

**Second message.** Her next attempt produces this text:

```
PR Steward can't be enabled right now: billing setup is temporarily unavailable
```

She leaves her settings alone, because the remedy for this message is to try again in a few minutes. Her retry a little later goes through.

**Third message: PR Steward is on but not watching any repositories yet.** Switching the feature on didn't attach it to any repository. Dana turns on PR Steward for the repository where her team does most of its work.

Each message called for a different response:

| Message on the Claude Ship page | Dana's response |
| :- | :- |
| Not available for the organization | Check the requirements, and add a username because **Runs for** was **Listed users only** |
| Billing setup temporarily unavailable | Wait a few minutes and retry |
| On, but watching no repositories | Turn PR Steward on for a repository |